# The session event stream for Managed Agents on Amazon Bedrock

A client follows a Claude Managed Agents session on Amazon Bedrock by reading its events. The beta Claude API provides the Stream Events endpoint for this, which delivers them as server-sent events:

```
GET /anthropic/v1/sessions/{session_id}/events/stream
```

The `session_id` path parameter selects the session to stream from.

Four event types report the session's status. `session.status_running` means that the agent is actively working. `session.status_idle` means that the agent has paused and is waiting for user input. `session.status_rescheduled` appears when the session is recovering from an error state and has been rescheduled for execution. `session.status_terminated` marks the end of the session, which can come from either an error or completion.

Other events describe threads. When a child thread is created, `BetaManagedAgentsSessionThreadCreatedEvent` is written to the parent thread's output stream so that clients observing the session see the creation. An agent-to-agent message is recorded on both sides. The target thread's input stream gets a delivery event, `BetaManagedAgentsAgentThreadMessageReceivedEvent`, when the message arrives. The sender's output stream gets an observability event, `BetaManagedAgentsAgentThreadMessageSentEvent`, when the message is sent.

One event in the stream's schema describes a feature that this platform lacks. The schema includes a stored `user.define_outcome` event, which holds the server-generated `outcome_id` that `span.outcome_evaluation_*` events reference. Amazon Bedrock does not support outcomes, however. A request that sends `user.define_outcome` fails with a 400 error, and when that error has details, `error.details.error_code` is `feature_unsupported_on_platform`.